**`daemon.lock` and repeated `nothing on stderr` failures in Claude Code on Windows**

`~/.claude/daemon.lock` is the lock file for Claude Code's background service, the process that hosts background sessions. On Windows, it can name a process that Claude Code can neither signal nor prove is gone. Each newly started service then concludes that another one holds the lock, and it exits. The symptom is `nothing on stderr` with exit code 1 on every start. When the failure repeats that way, delete `~/.claude/daemon.lock`, then open the session or dispatch again.